**Q: I've run OIDC federation elsewhere and like matching on my own token attributes. Can Anthropic's rules for Okta go beyond the Client ID?**

Yes, through custom claims. With Workload Identity Federation for the Claude API, the usual federation rule matches Okta's `sub` claim, which holds the service app's Client ID. For finer-grained scoping there are two steps. In Okta, open the custom authorization server's **Claims** tab and add the claims to the access token. In Anthropic's federation rule, match those claims with either the `claims` map or a `condition` written in Common Expression Language (CEL). Keep the overall match narrow while you do this: service apps on one authorization server share an issuer, and a rule without `subject_prefix` matches every one of them.